Someone tuning an automated review notices a gray area: an older Claude model name turns up that matches none of the examples written into the instructions. How should the reviewer decide whether it is merely behind or on its way out? The Claude Cookbooks `model-check` command, in `.claude/commands/model-check.md`, tells Claude to consult one page when it is unsure:

```
https://platform.claude.com/docs/en/about-claude/model-deprecations.md
```

The two possible categories are superseded, meaning still served with a newer model in the same family, and retired or deprecated, meaning that this page lists the model as Retired or Deprecated. The choice changes the feedback. A superseded model normally gets a recommendation to update, while a retired or deprecated one is flagged as must-fix because requests fail now or will after the retirement date.